**An agent's notes are still there after the session was removed**

During a session on self-hosted Claude Managed Agents, an agent writes notes to a memory store. Later the session is removed, yet the notes are intact. The same holds for last night's database backup and for any logs and traces that were exported while the session ran. This is expected behavior. Those are copies that live outside the database, and deleting a session through the API only removes the session and its history from the database itself.